**The result from my database MCP tool shows up cut short, with a file path attached. Did my server write that file? I never coded anything like it.**

Claude Managed Agents (beta) wrote it, with no code needed from you. Whenever the output of an MCP (Model Context Protocol) tool runs past 100,000 characters, roughly 25,000 tokens, the platform automatically saves it to a file in the sandbox. What the model gets in place of the whole result is a truncated preview plus the path to that file.

No rows were thrown away. The file holds the complete output, and the model can read the full content from that path. So a 180,000-character query result arrives as a preview and a path, while a 40,000-character one stays under the threshold.